**Limiting how Claude Code session content leaves a developer's computer**

An organization with the HIPAA configuration applied may want fewer routes by which session content can leave its developers' computers. Sample versions of two files address that goal: `managed-settings.json` and `managed-mcp.json`. They apply regardless of whether the HIPAA configuration is in effect. Both samples make up the HIPAA settings example, which the anthropics/claude-code GitHub repository describes in `examples/settings/README-hipaa.md`.